**We haven't chosen between cloud and self-hosted environments yet. Our Managed Agents need memory stores, and we're on Claude Platform on AWS. Does that affect the choice?**

It decides it: pick a cloud environment for any session that needs a memory store. On Claude Platform on AWS, Managed Agents sessions on self-hosted environments cannot attach memory stores. The failure shows up right away, because the request is rejected at session create. Sessions on cloud environments attach memory stores as usual, the same way they do on the first-party Claude API. This restriction is one of only three Managed Agents differences on Claude Platform on AWS. The other two are the 6-hour limit on autonomous running and the way self-hosted workers authenticate.